Once the growth-pulse skill in Anthropic's Small Business plugin has presented its report on sales and marketing performance, it instructs Claude to make a single offer: save the pulse as a file or post it to Slack. A Slack post is an outward write, so it happens only on an explicit yes, and the offer itself serves as the approval gate. If the owner says no or doesn't respond, Claude is to move on. The skill states the rule directly: "Do not ask twice."